**Two tools, one member name: picking out desktop calls**

If a request declares both computer use and browser use on Claude Platform, a call named `screenshot` or `key` could belong to either toolset, so the name alone can't decide where it goes. Your Python loop should skip everything that isn't a tool call for the desktop and route other tools' calls separately:

```python
for block in response.content:
    if block.type != "tool_use" or block.toolset_name != "computer":
        continue  # route other tools here if you declared them
    content = handle_computer_action(block.name, block.input)  # your handler
```

The deciding field is `toolset_name`, which reads `"computer"` on calls to `computer_toolset_20260801`.